**Our adapter spotted this in the middle of a customer's `messages` array for Claude Opus 5.6. Doesn't the Claude API expect system text only in the top-level `system` parameter?**

```json
{
  "role": "system",
  "content": "Plan mode is off. You can edit files."
}
```

That belief is out of date. On models and platforms that accept mid-conversation system messages, a `role: "system"` message inside `messages` is how an operator adds an instruction while the top-level system prompt stays the same. Leave it exactly where the customer put it.

Claude Opus 5.6 has preserved thinking, so moving the message into `system` makes the thinking already in the conversation invalid. The request then fails the prefix check, which catches changes to earlier content, and can get a 400 error.